An investor reading about IT firms wants to hear how HCLTech's own leader explains what sets the company apart in AI agents. C Vijayakumar, CEO and Managing Director at HCLTech, gave his view in the October 21, 2026 announcement of the partnership with Anthropic. "Few technology companies combine the scale of a global systems integrator with the product depth of an ISV," he said, using the abbreviation for independent software vendor. He argued that the combination gives HCLTech "a rare advantage to securely engineer and deploy Agentic AI at scale and deliver the business outcomes that matter most to our clients." He added that the partnership with Anthropic further strengthens those capabilities. The investor should record these as the chief executive's claims about his own company.